The admin at a survey-analytics company receives a portal link from an engineer who is arranging for clients' Claude requests on Amazon Bedrock to go unstored. She is already signed in, the AWS account was linked months ago, and she expects to have nothing left to do.

Setting up zero data retention (ZDR) for end customers on Amazon Bedrock still requires her to act, and she has 10 minutes from when the Anthropic Verification Portal opens:

1. Sign in to the chosen organization, even though the browser has an active session.
2. Link the AWS account again, even though it's linked to this organization already. If asked what the account is used for, pick **Customer use**.
3. Accept the **Platform Zero Data Retention terms**.

The third action can be skipped when the company accepted those terms before. Linking the account is then enough.